Suppose a Claude Managed Agents vault holding three credentials is deleted. An endpoint subscribed to both relevant webhook types is sent one `vault.deleted` event and three `vault_credential.deleted` events, one for each credential. Archival works similarly: `vault.archived` reports the vault, and `vault_credential.archived` covers credentials archived through it as well as those archived individually. New resources are announced by `vault.created` and `vault_credential.created`. An archive or delete event on a credential thus does not imply that someone acted on that credential directly.